**Q: What if a dev just installs an ancient Claude Code build? Does `enforceAnthropicSignIn` catch that?**

It doesn't. An old Claude Code version that doesn't have the organization sign-in ignores both your Enterprise Admin Console settings and `enforceAnthropicSignIn`, so the developer works in the terminal without your configuration. A developer can do this without administrator access. The key that limits it is `requiredMinimumVersion`, set in the computer's managed settings. Check what else runs on the machine first: don't set `requiredMinimumVersion` on a computer that also runs Claude Desktop on your provider, meaning the inference provider that your organization uses for model requests.